**Q: What do the options passed to `ZoomMtg.init()` in the Zoom Client View quick start actually do?**

In the Client View quick start for the Zoom Meeting SDK for Web, found in the Zoom plugin's zoom-meeting-sdk-web skill, `leaveUrl` is the URL to redirect to after leaving. Setting `disableCORP: !window.crossOriginIsolated` auto-detects SharedArrayBuffer, which the skill says HD video, gallery view and virtual backgrounds require. With `patchJsMedia: true`, media dependency fixes are applied automatically, and `leaveOnPageUnload: true` cleans up when the page unloads. The `externalLinkPage` option names a page for external links. The `success` and `error` callbacks report the result.

```javascript
ZoomMtg.init({
  leaveUrl: 'https://yoursite.com/meeting-ended',
  disableCORP: !window.crossOriginIsolated,
  patchJsMedia: true,
  leaveOnPageUnload: true,
  externalLinkPage: './external.html',
  success: () => { /* call ZoomMtg.join() here */ },
  error: (err) => console.error('Init error:', err)
});
```